To send Claude a conversation once and then only the additions, a developer follows a two-stage pattern in the Messages API. An opening request carries the whole conversation, which starts a thread. Every follow-up request carries just the new messages plus the previous response's ID. The pattern requires adding the `thread` parameter to the requests, and Anthropic calls the feature message threads.